**Q: I'm writing a shared runbook for "this credential isn't allowed to do that" errors from Claude. I figured I could list one permission-denied class and just change the suffix per language. Will that work?**

It works for five languages and fails for the sixth. The Claude API reports this condition as HTTP 403, meaning the action is not allowed for the credential. The Anthropic Python, TypeScript and Ruby SDKs raise `PermissionDeniedError`, and the Java and PHP SDKs throw `PermissionDeniedException`.

C# switches vocabulary entirely: its class is `AnthropicForbiddenException`, built on "Forbidden" rather than "PermissionDenied". Give C# its own line in the runbook. Also note there that a 403 is not retryable, so it belongs with the errors your code reports instead of repeating.